SEP-2484, a Model Context Protocol (MCP) proposal created 2026-03-27, extends the sponsor responsibility from SEP-1850, which has the sponsor track reference implementation progress before marking a SEP `Final`. For in-scope Standards Track SEPs, those introducing or modifying observable protocol behavior, the sponsor also confirms one of two things: a conformance scenario tagged with the SEP number is merged with a complete traceability file, or an exemption is documented in the SEP.